# How storage serves a file download to Claude

A tool on a remote MCP server can hand a file to Claude through File Uploads and Downloads (`io.modelcontextprotocol/files`), an experimental MCP extension in which breaking changes are expected. The tool's result lists a download target, an entry that gives the file's URL, and Anthropic's servers fetch the bytes from there. Claude does this only for connectors that people add from the Connectors Directory.

Claude can request the file in one piece. When the target sets `"credentials": "omit"`, Claude can also request it in parts, or continue from the point where an earlier request stopped.

A plain `GET` must be answered with status `200` and the whole file. A `GET` with a `Range` header calls for status `206`, the bytes that the header names, and a `Content-Range` header. Storage without support for parts answers `200` with the whole file, and the cost is that a file too large for one request can't be fetched.

The body goes out uncompressed. Where possible, every response carries the same strong `ETag`, since Claude might not finish a large download without one. A redirect fails the download, as does any status other than these two.

Each `GET` is also timed, and missing any of these limits fails the download:

| Stage | Limit |
| - | - |
| Start of the response | 30 seconds |
| Body | 30 seconds plus 1 second for each 256 KiB, with at least 1.875 MiB in any 30 seconds |
| Whole request | 290 seconds |

A 20 MiB body holds 80 units of 256 KiB, so it has 110 seconds.